`process.stdout.write()` belongs in the delta handler of TypeScript code that prints a Claude API stream. The guideline behind it is that streamed output should always be flushed, so that each fragment is displayed immediately. With the Anthropic TypeScript SDK, the call takes the text of each `text_delta`:

```typescript
const stream = client.messages.stream({
  model: "claude-opus-5-6",
  max_tokens: 64000,
  messages: [{ role: "user", content: "Describe a lighthouse" }],
});

for await (const event of stream) {
  if (
    event.type === "content_block_delta" &&
    event.delta.type === "text_delta"
  ) {
    process.stdout.write(event.delta.text);
  }
}
```